**Setting only the advisor's `model` to `claude-fable-5-2`**

`claude-fable-5-2`, given as the `model` in an advisor tool definition, is accepted by every executor model. The executor is the model that receives the advice, and it can stay exactly as configured while the advisor changes. The advisor tool is in beta. One consequence needs a check in application code: a Claude Fable 5.2 advisor returns its advice encrypted, which matters to anything that reads the advice text. The edit changes `tools`, so it belongs in new conversations.